A design agency pays for Claude on Premium seats, and its operations manager, Lucía, wonders whether her designers can share one monthly amount and what that amount would cover.

The feature she is asking about is the Claude pooled budget, a single monthly amount shared by a group. Pooled budgets are on usage-based Enterprise plans, and also on Standard or Premium seat plans that have usage credits enabled. On those seat plans, a pooled budget applies only to usage credits. For Lucía's agency, that means two things: usage credits must be enabled on the Premium seat plan for pooled budgets to be available, and the shared amount would cover usage credits alone.